Keiko maintains a bot that follows long city council meetings. She wants it to check regularly that the far end is still listening, and to remember when it last heard an answer.

The Zoom plugin's RTMS (Real-Time Media Streams) bot example does this in `setupKeepAlive(ws)`, called on the media WebSocket. It sends `ws.ping()` every `config.keepalive_interval_ms` (default 5000), but only while the socket's `readyState` equals `WebSocket.OPEN`. Every `pong`, the reply to a ping, refreshes `lastPongReceived`, which a separate timer uses to detect silence.

```javascript
keepAliveInterval = setInterval(() => {
    if (ws.readyState === WebSocket.OPEN) {
        ws.ping();
    }
}, config.keepalive_interval_ms);

ws.on('pong', () => {
    lastPongReceived = Date.now();
});
```

If Keiko changes the interval, the example recommends 3s to 30s and cites Zoom's docs for the 3s minimum.